`CreateSession` is the IAM action behind `POST /v1/sessions` for Claude Managed Agents on Claude Platform on AWS, and `ListSessions` is the one behind `GET /v1/sessions`. On `/v1/sessions/{id}`, the HTTP method selects the action: `GetSession` for `GET`, `UpdateSession` for `POST`, and `DeleteSession` for `DELETE`. `ArchiveSession` authorizes `POST /v1/sessions/{id}/archive`. The six belong to the `aws-external-anthropic` namespace, and CloudTrail counts them as Data events.